Multi-source analysis with Claude's Databricks connectors means combining database queries, vector searches and custom functions in one piece of work. To validate an investment thesis, for example, Claude might query historical financial performance from a portfolio database, search past due diligence reports for similar sector investments, and apply the firm's proprietary IRR (internal rate of return) function to model expected returns. Iterative exploration is also supported: Claude can query data, analyze the first results, and refine later searches based on them.